An instructional coach wants three veteran teachers to grade a batch of machine-written lessons by hand, and she wonders whether a checklist built for automated grading will work for people. The rubrics in the GitHub repository anthropics/k12-teacher-skills allow for it.

Each rubric criterion represents one specific aspect of a classroom artifact generated by a large language model (LLM). The criteria are designed for LLM-as-judge prompts, in which a model is handed the materials and the rubric and asked to score them. Learning Commons and Anthropic, who developed the rubrics, say that the criteria can also be applied by human evaluators or adapted for deterministic scoring. The coach's teachers can therefore act as the evaluators and apply the same criteria themselves, while a developer colleague could use them in a judge prompt or adapt them for deterministic scoring.